**Worked example: one Claude Haiku 5.5 tagging service, three deployments**

A team tags product listings with Claude Haiku 5.5 through the Messages API and deploys the service three times: on the Claude API, on Claude Platform on AWS, and on Claude Models on Google Cloud (Anthropic managed). It has chosen `"us"` as its inference geo, the geography where model inference runs.

*Step 1: confirm the model.* Claude Haiku 5.5 supports data residency over the Messages API on all three platforms. If the service later became a Claude Managed Agents agent, support would cover the Claude API and Claude Platform on AWS only.

*Step 2: choose where the value lives.* The Messages API offers two routes. A workspace default (`default_inference_geo`) leaves the calling code untouched. The other route adds a field to the body of every `POST /v1/messages` request:

```json
"inference_geo": "us"
```

*Step 3: account for the cloud restrictions.* On Claude Platform on AWS, the locked setting is workspace geo, which governs storage at rest and endpoint processing. On the Anthropic-managed Google Cloud platform, workspace geo is locked and so are the workspace's inference geo settings. The team cannot set a default there, so it sends the field on each request and uses that same code in all three deployments.

*Step 4: expect the price change.* US-only inference for Claude Haiku 5.5 costs 1.1x the standard rate on these three platforms, and the multiplier also applies to the higher prices for prompts over 100,000 tokens.

*Step 5: measure.* The Usage and Cost Analytics API is the tool for tracking usage and costs by inference geo.